**Q: Whiteboarding a Claude API tool call for my team. Once Claude asks for a tool and my code runs it, which messages get added to the conversation, and in what order?**

Two messages, with the assistant one first. In client-side tool use, where your application executes the tool, you append Claude's own `content` as an assistant message, then a user message holding a `tool_result` block. The Python chatbot in Anthropic's customer support agent guide does it like this:

```python
self.session_state.messages.append(
    {"role": "assistant", "content": response_message.content}
)
self.session_state.messages.append(
    {
        "role": "user",
        "content": [
            {
                "type": "tool_result",
                "tool_use_id": tool_use_id,
                "content": f"{result}",
            }
        ],
    }
)
```

Here `response_message` is the API response that requested the tool. `tool_use_id` is the `id` copied from Claude's `tool_use` block, and `f"{result}"` turns the tool's output into a string. The user message's `content` is a list containing the block.